**CLAUDE.md is read automatically**

`CLAUDE.md` is the file that Claude Code reads on its own in future conversations, without you having to ask for it. Whatever you document there influences all later interactions, including coding standards, project-specific notes and architectural decisions. As the file captures more of the project's patterns and requirements, Claude Code becomes increasingly effective on that project. The `/init` command creates the file by summarizing a scan of the codebase.